**I was about to just type a 1.x pin for `anthropic` into my requirements and commit. Anything to verify first?**

Make sure the release exists. A pin for the Anthropic Python SDK is only useful if pip can install it, and this command shows what has been published:

```bash
pip index versions anthropic
```

Find the 1.x entries in the output and target the newest of them. Should the list contain no 1.x release at all, stop there instead of committing a requirement that can't be installed.

Pick from the 1.x line specifically. A 2.x release is a different destination: it sends Claude API version `2026-10-21` rather than the `2023-06-01` that 1.x sends, and reaching it is a separate API version migration.